Importing content into Zoom Docs touches separate OAuth permissions for uploads and for imports, as the granular scopes reference in the Zoom plugin for Claude (anthropics/knowledge-work-plugins) shows. Checking the status of a file import takes `docs:read:import` or `docs:read:import:admin`. Making a new file by import takes `docs:write:import` or `docs:write:import:admin`. Creating a file upload, meant for docs import or for attachments, takes `docs:write:file_uploads` or `docs:write:file_uploads:admin`.